Watch mode is one of the two modes of `diligence-grid`, a Claude Managed Agent template in anthropics/claude-for-legal; the other is grid mode, and each steering event selects which one runs. In watch mode the agent monitors a virtual data room for uploads made since a cutoff, classifies each against the deploying team's diligence request-list categories, and flags those in the high-priority categories: Material Contracts, Litigation and IP. It classifies metadata and previews, not full documents, so the README says to treat its report "as a queue, not a filter."